Can an agent still send data out after its sandbox is cut off from the internet? In self-hosted Claude Managed Agents on Kubernetes it can, through model calls and MCP servers. Those connections come from your server and not from the sandbox pod, so they function whichever mode is set, including `closed`. Only traffic that originates in the sandbox is limited by `egress.mode`.